**Where a Claude agent team keeps its per-run state**

A lead and its helpers each hold a separate Messages API conversation, so something outside them must store pending messages, an `asyncio.Event` for each agent, who is in which status, how many task-tool calls each agent made (`usage`), and the run's `log`. The Claude Cookbook's Python recipe on multi-agent teams under latency pressure and budgets puts all of that in one object per run, the `Hub`. Naming helpers is also its job: a counter starting at 1 yields `helper1`, then `helper2`.

```python
def register(self, name: str) -> str:
    self.status[name] = "active"
    return name

def new_helper_name(self) -> str:
    return self.register(f"helper{next(self._ids)}")
```